Claude Code's loopback redirect, the OAuth callback that it uses when signing in to a remote MCP server, needs a port-agnostic match from the authorization server, meaning that the redirect is accepted whatever its port number. That match has to cover the host `localhost` as well as `127.0.0.1`. This is one of the places where Claude's OAuth client is stricter or more specific than the MCP authorization specification.